**Q: How do I sign someone up for an on-demand video channel in Zoom Events, and where do I see who has already signed up?**

Use the channel's `registrations` path in the Zoom Events API. A POST request makes a Video On-Demand (VOD) channel registration, and a GET request lists the registrations:

```
POST /zoom_events/hubs/{hubId}/vod_channels/{channelId}/registrations
GET  /zoom_events/hubs/{hubId}/vod_channels/{channelId}/registrations
```

The POST operation's ID is `VODTicketRegistration`, and the GET operation's ID is `ListVODRegistration`. Each call identifies the channel by its hub ID and channel ID, with no event ID in the path. The Zoom plugin, a partner-built Claude plugin in Anthropic's knowledge-work-plugins repository, lists both in its Events reference under Video On-Demand Registrations, relative to the base URL `https://api.zoom.us/v2`.